**Where beta values go on Bedrock**

In Anthropic's Python SDK, a method for a beta API adds that API's value to the `anthropic-beta` header by default. Bedrock takes one more step, as noted in CLAUDE.md, the contributor guide of `anthropics/anthropic-sdk-python`: the header's value is copied into the request body. The field that receives it is spelled with an underscore, `anthropic_beta`.